**A tweet that looks positive but is negative**

Calling a film "the best movie I've seen" sounds like praise, yet the full tweet "Yeah, sure, that was the best movie I've seen since 'Plan 9 from Outer Space'" is negative: its point of comparison is a movie famous for being among the worst ever made. Anyone writing a Claude prompt that sorts tweets into "Positive" and "Negative" has to account for this gap between surface wording and real sentiment. The corner case at work is sarcasm.